**`track_progress` in Claude Code Action v1.0**

`track_progress` is an input new in Claude Code Action v1.0. Set to `true`, it forces tag mode with tracking comments and brings back the progress indicators that v0.x agent mode had. It exists because v1.0 automation mode, meaning a workflow with the `prompt` input, doesn't create tracking comments by default, a choice made to reduce noise.

```yaml
- uses: anthropics/claude-code-action@v1
  with:
    track_progress: true # Forces tag mode with tracking comments
    prompt: |
      REPO: ${{ github.repository }}
      PR NUMBER: ${{ github.event.pull_request.number }}

      Review this PR for security issues
    anthropic_api_key: ${{ secrets.ANTHROPIC_API_KEY }}
```